Two IDs have to be on hand before Java code opens a session in Claude Managed Agents (beta): that of an agent and that of an environment (`env_...`). The session request points to both instead of creating them. The agent reference is placed in `.agent(...)`, the environment's ID in `.environmentId(...)`, and a label in `.title(...)`. All three are methods of `SessionCreateParams.builder()`, whose output is submitted with `client.beta().sessions().create(...)`.

```java
var params = SessionCreateParams.builder()
    .agent(BetaManagedAgentsAgentParams.builder()
        .id(agent.id())
        .version(agent.version())
        .build())
    .environmentId(environment.id())
    .title("Quickstart session")
    .build();
var session = client.beta().sessions().create(params);
```